On Claude Haiku 5.5, a late result and the user's text should travel in separate requests. A late result, in async tools on the Claude Messages API, is a `tool_result` block sent for a call that was earlier answered with `status: "running"`. Claude Haiku 5.5 disregards one more often when user text shares the message. The application therefore sends the ready result alone, receives Claude's response, and sends the user's text afterward.